Each MBE-style question in a study session of the law-student plugin, from Anthropic's claude-for-legal repository, carries one of two labels: `[UBE/majority]` or `[state-specific]`. MBE stands for Multistate Bar Examination and UBE for Uniform Bar Examination. The questions are run by loading the `bar-prep-questions` skill and applying what it sets out under `## Jurisdiction handling`. A student working on a bar prep subject gets this mode by default, and it corresponds to the `--mbe` flag of the `session` skill.